A finance lead wants a picture of a token swap to talk through with her team, and she asks how Claude produces it and what planning comes before the drawing.

The `tres-tx-story` skill in the TRES Finance plugin for Claude Code renders its flow diagram with the `show_widget` tool, also called the Visualizer. The output is an HTML widget containing an inline SVG diagram. The skill requires a pre-render checklist, to be done "before writing a single SVG element". The checklist has three parts. First, Claude prepares all label strings, each a token amount plus symbol, and checks that they fit the space available. Second, it counts the arrows and calculates the SVG height. Third, it lays out the arrows' Y positions. The SVG elements are written only after those three parts are done.